"Pitch an Idea" is Option 1 of the scientific-problem-selection skill in Anthropic's bio-research plugin (repository anthropics/knowledge-work-plugins). Once the user has shared a short version of an idea, the skill has Claude summarize it, noting the general area of research and highlighting the idea's kernel. Claude then asks for four details: what exactly the user wants to do, how they currently plan to do it, why it will be a big deal if it works, and what they think the major risks are. Answers may be brief, and the user may say where they are unsure.